**Q: I assumed the "Building with the Claude API" course was all plumbing, keys and requests and so on, so I was going to look elsewhere for how to write prompts. Should I?**

You can study prompt writing in the same course. "Building with the Claude API" on Claude Academy has a section named "Prompt engineering techniques", the third in the course. It has five lessons:

- Prompt engineering
- Being clear and direct
- Being specific
- Structure with XML tags
- Providing examples

The section finishes with a quiz on prompt engineering techniques. It sits directly after the "Prompt evaluation" section and before "Tool use with Claude".